**Code review: one pagination helper for every Claude API list**

A pull request proposed this Python helper for all Claude API list endpoints. Here `fetch` is the team's own function that sends a GET request and returns the parsed JSON body.

```python
def list_all(fetch, path):
    params = {"limit": 50}
    while True:
        body = fetch(path, params)
        yield from body["data"]
        if body["next_page"] is None:
            break
        params["page"] = body["next_page"]
```

**What is right.** Every list response holds one page in `data`. On endpoints with `page` cursors, `limit` bounds the page size, `next_page` supplies the following cursor, and `null` marks the end. The loop handles those correctly.

**Blocking issue.** The helper assumes that scheme is universal. The Models API (`GET /v1/models`), the Message Batches API, and several Admin API endpoints paginate differently. Their query parameters are `after_id` and `before_id`, not `page`. Their responses contain `has_more`, `first_id`, and `last_id` in place of `next_page`, so `body["next_page"]` has nothing to read. Check each endpoint's reference page for its exact fields, and give those endpoints a separate code path.

**Future risk.** A follow-up plans to let callers flip the sort. Where sorting is supported, `order` accepts `asc` or `desc`, and a `page` cursor is tied to the `order` that produced it. Changing direction means dropping the saved cursor and starting again without `page`.

**Suggestion.** For sessions in the beta Sessions API, the official SDKs already follow `next_page`. Python uses `for session in client.beta.sessions.list()`, and TypeScript uses `for await (const session of client.beta.sessions.list())`.